**Q: I've got a device code from Zoom. What exactly do I send to check whether the user has approved it?**

Poll the token endpoint. In Zoom's Device Authorization Flow, the device POSTs to `https://zoom.us/oauth/token` with `grant_type=urn:ietf:params:oauth:grant-type:device_code` and the `device_code`. The request carries an `Authorization: Basic` header holding base64-encoded `CLIENT_ID:CLIENT_SECRET`, and its content type is `application/x-www-form-urlencoded`. The Zoom plugin's example makes each poll like this:

```javascript
const response = await axios.post(
  'https://zoom.us/oauth/token',
  qs.stringify({
    grant_type: 'urn:ietf:params:oauth:grant-type:device_code',
    device_code: device_code
  }),
  {
    headers: {
      'Authorization': `Basic ${Buffer.from(
        `${process.env.ZOOM_CLIENT_ID}:${process.env.ZOOM_CLIENT_SECRET}`
      ).toString('base64')}`,
      'Content-Type': 'application/x-www-form-urlencoded'
    }
  }
);
```

A successful response holds the access and refresh tokens.